If events in a Zoom Meeting SDK app built with React Native seem to behave at random, the listeners are the place to look. They may have been attached more than once, or removed sooner than they should have been. The Zoom plugin for Claude puts it this way in the decision tree of its Meeting SDK React Native runbook: "Random event behavior -> listeners attached multiple times or detached too early."